After upgrading the `anthropic` Python SDK from 0.x, a developer may want to confirm two things at once: that the installed release is on the 1.x line, and that its HTTP dependency loads. In 1.x that dependency is `httpx2`, which replaced `httpx`. With 1.x installed in the environment, a single line imports both packages and prints the SDK's version number:

```bash
python -c "import anthropic, httpx2; print(anthropic.__version__)"
```